# Deployment checklist: secrets for a Java service on Claude Managed Agents

A Java service built on Claude Managed Agents (beta) may handle two secrets besides its API credentials: one for verifying incoming webhooks and one for reaching an MCP server. The Anthropic Java SDK expects them in different places.

**1. Put the webhook signing secret in an environment variable.** Set `ANTHROPIC_WEBHOOK_SIGNING_KEY`, which a client made by `AnthropicOkHttpClient.fromEnv()` reads.

**2. Pass every webhook through `unwrap`.** It checks signature and timestamp and parses the event. Otherwise it throws `AnthropicWebhookException`.

```java
import com.anthropic.core.UnwrapWebhookParams;
import com.anthropic.core.http.Headers;

var webhookEvent = client.beta().webhooks().unwrap(UnwrapWebhookParams.builder()
    .body(rawBody)
    .headers(Headers.builder().putAll(requestHeaders).build())
    .build());
```

**3. Check the two inputs.** `rawBody` is the request body as it arrived, and a re-serialized version must not be used. `requestHeaders` is a `Map<String, List<String>>`.

**4. Keep MCP credentials out of the agent definition.** The agent declares the server by name and URL, with no authentication. The following call goes on `AgentCreateParams.builder()`, and its class is in `com.anthropic.models.beta.agents`.

```java
.addMcpServer(BetaManagedAgentsUrlMcpServerParams.builder()
    .name("github")
    .url("https://api.githubcopilot.com/mcp/")
    .build())
```

**5. Store MCP credentials in a vault.** A vault contains credentials for MCP server URLs, and the session, not the agent, attaches it.

| Secret | Location |
|---|---|
| Webhook signing secret | `ANTHROPIC_WEBHOOK_SIGNING_KEY` |
| MCP server credentials | A vault attached to the session |